CS9174 is the C# compiler error produced when a bare collection expression, `[...]`, is assigned to a message's `Content` in the Claude API C# SDK. Content made of several blocks, such as images, documents and text, needs an explicitly constructed `new List<ContentBlockParam> { ... }`, where `ContentBlockParam` is the type for one block of a request message.

```csharp
new UserMessageParam
{
    // Content = [ ... ],  // error CS9174
    Content = new List<ContentBlockParam>
    {
        new ImageBlockParam { Source = new UrlImageSource { Url = "https://example.com/floorplan.jpg" } },
        new TextBlockParam { Text = "How many rooms are drawn here?" },
    },
}
```